# Questions about where Claude can run code and what it can reach

The answers below come from Boolean settings returned by the Compliance API endpoint `GET /v1/compliance/organizations/{organization_id}/settings`.

**Which setting shows whether Claude can run code in chats?**
That is `code_execution_enabled`, which admins know as "Cloud code execution and file creation". It covers running code in the cloud and creating files in chats. Cowork and Claude Code are configured by settings of their own.

**Does a false `code_execution_network_egress_enabled` mean that Cowork is offline?**
It does not. The "Network access" setting concerns code that Claude runs in chats. Turning code execution off for chats makes the value false even if Cowork has network access.

**Can Claude on the web reach a member's computer?**
Look at `computer_access_enabled` ("Computer access"). When it is true, members can let Claude access their files, apps and browser from Claude on the web, the Claude mobile apps or scheduled tasks. For Claude Code Remote Control, use `claude_code_remote_control_enabled`.

**Who controls the network allowlist in the standalone Claude Science desktop app?**
The organization does when `claude_science_managed_network_allowlist_enabled` is true, and each member does when it is false.

**What can Claude Science connect to?**
SSH hosts are reported by `claude_science_ssh_hosts_enabled`. In the standalone app, Modal cloud compute is reported by `claude_science_modal_enabled`, scientific model endpoints by `claude_science_scientific_model_endpoints_enabled`, and custom connectors by `claude_science_custom_connectors_enabled`. Custom skills and memory in that app appear as `claude_science_custom_skills_enabled` and `claude_science_memory_enabled`.

**Can local Claude Science work move into an organization account?**
`claude_science_local_work_import_enabled` answers this for work saved on the member's computer under another sign-in.